**If my system prompt says "wait for my go-ahead," can I count on that as a gate before a Managed Agents workflow run begins?**

No, treat it as guidance only. A workflow run in Claude Managed Agents (beta) is a background program of many agents that the session's agent starts on its own determination. You can ask for a plan first:

```text
Before you start a run, describe its phases and how many agents each one runs. Then wait for my go-ahead.
```

The platform has no approval step before a run starts, though, so nothing enforces that instruction. Permission policies don't fill the gap either: they apply to the tools that a run's agents call, not to starting the run. Workflow runs need the `multiagent_20261001` type, which Amazon Bedrock doesn't support.